Chat, Cowork and Code are the three pillars in Anthropic's guide "Claude for the financial industry," and each has its own audience. Chat is for every knowledge worker and covers policy and memo drafting, research synthesis, and email and client communications. Cowork is for business operators and analysts, with humans in the loop, and covers deal room prep, KYC and onboarding, and portfolio and ops reviews. Code is for engineers and quants and covers legacy COBOL and Java migration, quant notebooks and models, and test and review automation.